**Q: How do I install 10x Genomics in Claude? Steps please.**

As an individual user, you install it as a desktop extension from inside the Claude Desktop App:

1. Download the Claude Desktop App.
2. In the app, go to Settings > Extensions.
3. Click "Browse extensions".
4. Click "10x Genomics".
5. Click "Install".
6. Follow the instructions to authenticate with your 10x Cloud Analysis account.

A 10x Cloud Analysis account can be created for free if you lack one. On a Team or Enterprise plan where the Desktop Extension Allowlist restricts extensions, an Organization Owner must add 10x Genomics to the team so you can access it.